**Who writes what in a Claude Messages API tool call**

A tool call involves three pieces of JSON, and sorting them by author makes the exchange easier to read. The values below come from Anthropic's weather example with `claude-opus-5-6`.

| Piece | Written by | Location |
|---|---|---|
| Tool definition | Your code | Top-level `tools` array of the request |
| `tool_use` block | Claude | Response `content`, then resent in an `assistant` message |
| `tool_result` block | Your code | The `user` message after that `assistant` message |

**The definition** tells Claude what it may call. It has a `name`, a `description` and an `input_schema`, an object schema listing `properties` and the `required` ones:

```json
{
  "name": "get_weather",
  "description": "Get the weather forecast for a city.",
  "input_schema": {
    "type": "object",
    "properties": { "city": { "type": "string" } },
    "required": ["city"]
  }
}
```

**The call** is a content block with four fields. The `input` field holds the arguments, here a value for the required `city`:

```json
{
  "type": "tool_use",
  "id": "toolu_01T1x1fJ34qAmk2tNTrN7Up6",
  "name": "get_weather",
  "input": { "city": "San Francisco" }
}
```

**The result** reports what the tool returned:

```json
{
  "type": "tool_result",
  "tool_use_id": "toolu_01T1x1fJ34qAmk2tNTrN7Up6",
  "content": "Morning fog, then sun. High of 64°F, wind 15 mph."
}
```

Authorship lines up with roles. Claude produced the call, and it stays under `assistant` when your code sends it back. The result travels under `user`, even though no person typed it. One value crosses from Claude's block into yours: the call's `id`, which your code copies into `tool_use_id` so that the two match.